**Q: My understanding is that the Claude Agent SDK is just the client library for Claude Managed Agents. So I install `claude-agent-sdk` and point it at the hosted service, right?**

They are two different products. The Claude Agent SDK (`claude-agent-sdk`) is a library that runs the agent loop inside your own process, on your own infrastructure. Claude Managed Agents (CMA) is a hosted REST API in which Anthropic runs the loop and the sandbox. You reach CMA through the standard Anthropic SDK's beta surface, which in Python is `client.beta.agents`, `client.beta.sessions` and `client.beta.sessions.events`.

The two are complementary. A typical flow is to prototype locally with the Agent SDK and run in production on Managed Agents. A CMA integration itself, such as one that connects MongoDB Atlas, is built on the beta sessions and events API.